To assess a site's search engine optimization (SEO) health or to find keyword opportunities, a user of Claude's Marketing plugin can run one comprehensive audit. Keyword research and on-page analysis are part of it, together with content gaps, technical checks and a comparison with competitors. The audit is run with the `/seo-audit` command.